**Q: I'm new to Claude in Chrome. What should I ask for so that it gets me ready for tomorrow's meetings?**

Claude in Chrome, the extension that lets Claude work in your browser, can run a checklist for each meeting. With Google Calendar (showing tomorrow) and Gmail open and logged in, try:

```
Look at my calendar and help me get ready for tomorrow.

For each meeting:
- Tell me if it's internal or external (check the attendee domains)
- Find any recent email threads with those attendees about this topic
- Flag if the meeting is missing a room (for in-person) or a video link (for remote). If it is, assign one to the meeting.
- For external meetings, note anything I should review beforehand, like relevant docs attached to the meeting or related emails.
```

Finish by asking for a quick prep summary for the day.